**Continue the draft or start it over?**

A real-estate tool writes property descriptions with claude-sonnet-5-5. After a refusal midway through, the developer isn't sure whether the second model should pick up the half-written text or receive the original request again.

Fallback credit, in beta on the Claude API (`fallback-credit-2026-07-01`), answers this with `stop_details.fallback_has_prefill_claim`, returned beside the credit token that the retry redeems. When it is `true`, the retry can continue the refused response by adding the refused `content` as an assistant message. The unchanged request also redeems the token, so either form works, with one exception: if server or MCP tools ran before the refusal, the unchanged request doesn't redeem, and the retry has to continue.

On some cloud platforms the field can be missing while `fallback_credit_token` has a value. Code there should not treat an absent field as an absent token.